A basic skill for Claude is a folder containing a `SKILL.md` file. The file starts with YAML frontmatter, and the markdown below it holds the instructions, examples and guidelines that Claude follows when the skill is active. The template-skill in the anthropics/skills repository can be used as a starting point:

```markdown
---
name: my-skill-name
description: A clear description of what this skill does and when to use it
---

# My Skill Name

[Add your instructions here that Claude will follow when this skill is active]

## Examples
- Example usage 1
- Example usage 2

## Guidelines
- Guideline 1
- Guideline 2
```